Three sample designs illustrate what a macOS app built on Zoom's Meeting SDK can look like: a desktop collaboration app for enterprises, a custom meeting app rich in media features, and an operations console for training. All three are outlined in a high-level scenarios file, `high-level-scenarios.md`, within the macOS folder of the Meeting SDK skill. The skill belongs to the Zoom plugin for Claude, which is partner-built and sits under `partner-built/zoom-plugin` in the anthropics/knowledge-work-plugins repository on GitHub.